A ticketing marketplace copies one helper between services: it asks Claude for a long event description over a live connection and returns the finished reply. The Python original calls `stream.get_final_message()`, and pasting that name into the TypeScript storefront and the Ruby back office gets nowhere.

In all three Anthropic SDKs, the Messages API streaming call is `.stream()`, but the helper that collects all events into the complete `Message` has its own name in each:

| SDK | Complete `Message` |
|---|---|
| Python | `stream.get_final_message()` |
| TypeScript | `stream.finalMessage()` |
| Ruby | `stream.accumulated_message` |

The storefront switches to `stream.finalMessage()` and the back office to `stream.accumulated_message`. The Python and TypeScript SDKs each offer multiple ways of streaming, and the Python SDK allows both sync and async streams, so the original can also run in an async worker.